**How can I see through the API who a member's plugin has been shared with in our Claude Enterprise org?**

Call the List Plugin Shares endpoint of the Claude Plugins API: `GET /v1/organizations/plugins/{plugin_id}/shares`. For a member-owned Plugin, it returns each share that the owner has given. A share goes to one of three audiences: everyone in the organization, an RBAC Group, or a single member. Results are ordered by grant time, with the most recently granted share first.

Two limits apply. The endpoint covers member-owned Plugins only, so an organization-owned Plugin returns 404. The Plugins API is also restricted to Claude Enterprise organizations, which excludes Claude Platform (Claude Console) organizations and organizations with HIPAA readiness enabled.